**Creating a block entry in a Claude Tag Bundle from a script**

A script that must refuse requests to a host sends this body, authenticated with an Enterprise Admin API key and carrying the Claude Tag API headers:

```json
{"match": {"hosts": ["example.com"]}, "action": {"type": "block"}}
```

Both `match` and `action` are required, and `{"type": "allow"}` would permit the requests instead. The response is the domain entry just created. The call is a `POST` to `https://api.anthropic.com/v1/organizations/claude_tag/bundles/{bundle_id}/domains`, part of the beta Claude Tag API for Claude Enterprise organizations.